**Q: I manage our Anthropic setup in Terraform. Is there a way to see which certificates belong to one of our tunnels?**

Yes. The Anthropic Terraform provider includes a data source named `anthropic_beta_tunnel_certificates`. It lists the certificates registered against a tunnel and returns them in a read-only attribute list called `items`. You pass the tunnel's ID and read the list back:

```hcl
data "anthropic_beta_tunnel_certificates" "example" {
  tunnel_id = "tnl_..."
}

output "certificates" {
  value = data.anthropic_beta_tunnel_certificates.example.items
}
```

Because `items` is read-only, you never set it in the configuration. The provider itself is in public beta, and Anthropic notes that breaking changes may require updates to your configuration as development continues.